Each Plugins API read scope (`read:plugins`, `read:org_audit`, `read:compliance_org_data`) carries access to members' own plugin files in a Claude Enterprise organization. A key with any one of them can download the files of plugins in personal marketplaces, and that includes files hidden from view in claude.ai's admin settings. `read:compliance_org_data` does so only while the Compliance API is on. The Compliance API Activity Feed may capture such a download, but no record is guaranteed, so a missing entry does not prove that no download took place.